**My usual routine is reload, retry, then ask a teammate. OK for the "no longer shows" refusal?**

Skip all three steps for this one. When the Security posture page in claude.ai refuses a save because the attestation has a comment your organization cannot see, a reload does not lift the refusal. It can also apply to every member who can attest, an Owner included, so a teammate may hit the same refusal.

The greater danger is that the retry succeeds. In some cases the page does not refuse the second save, and saving can then delete the comment without showing it to anyone first. That is why neither you nor another member should try again. Contact your Anthropic account team, and don't clear the attestation first.